**How do I get the Claude API to drop old tool output for me, so I don't have to trim the message list myself?**

Use tool-result clearing, a beta context edit that runs server-side. Send the beta `context-management-2025-06-27` with your request, and add an entry of type `clear_tool_uses_20250919` to the `edits` array of the `context_management` parameter. In Python, the two arguments look like this:

```python
betas=["context-management-2025-06-27"],
context_management={
    "edits": [
        {
            "type": "clear_tool_uses_20250919",
            "trigger": {"type": "input_tokens", "value": 30_000},
            "keep": {"type": "tool_uses", "value": 4},
        }
    ]
},
```

The API then handles token counting and triggering, and it keeps each `tool_use` block correctly paired with its `tool_result`. Old results are replaced with short placeholders, while the record that each call happened stays in the conversation.